**Q: In the Zoom Meetings API, `recordingSettingUpdate` must be the call that changes recording settings, given the name. Right? Also, where do recording analytics come from?**

Despite the name, `recordingSettingUpdate` is the operation ID for reading the settings. The Zoom plugin's Meetings reference in anthropics/knowledge-work-plugins lists both operations on `/meetings/{meetingId}/recordings/settings`. GET, which gets meeting recording settings, has the ID `recordingSettingUpdate`. PATCH, which updates them, has the ID `recordingSettingsUpdate`, with "Settings" in the plural. Analytics for a meeting or webinar recording come from two other Cloud Recording endpoints:

```
GET /meetings/{meetingId}/recordings/analytics_details
GET /meetings/{meetingId}/recordings/analytics_summary
```

The first returns the recording's analytics details and the second returns its analytics summary.